**Making MCP events as simple to implement as tools**

Implementing an event should take no more effort than implementing a tool: that is the goal set for server SDKs in SEP-3415 (Model Context Protocol Events Extension, 2026-10-05), in guidance that is non-normative. The extension has three delivery modes, namely poll, push and webhook, yet the author is not expected to write separate code for each. The client's request determines the mode, the SDK performs the delivery, and the author contributes a single function that reports what changed after a given cursor. That function is called the check function.